A reviewer reading a pull request for a solar installer's quote-drafting agent spots a secret pasted between two ordinary options in the server's YAML file. The author says that one file for everything is easier to copy between machines.

The change should be rejected. A self-hosted Claude Managed Agents server splits its inputs: settings come from one YAML file, and credentials never go in that file. This holds for `compose.config.yaml` on Docker Compose and for the Helm chart's `server.config` value on Kubernetes.

The server gets credentials in two ways: from environment variables, or from the identity that the cloud provider attaches to the host. The author removes the secret from the YAML and uses one of those. On Compose, a variable's name goes in the `environment:` list of the `cma-server` service in `docker-compose.yml`, its value goes in `.env`, and `docker compose up -d` applies it.